To change product settings for a whole tenant in Claude for Government, a tenant administrator starts in the tenant view of the admin portal. From that view, the administrator goes to **Settings > Config**, which opens the Config page at the tenant level. That page holds the controls for setting defaults across the tenant, locking settings against changes by organizations, and previewing the effect of a change on each organization.